**The `block_not_recorded` error**

`block_not_recorded` is an error code that comes with HTTP status `503` from the Claude API's Deny Connector Request endpoint, `POST /v1/organizations/connector_requests/{directory_connector_id}/deny`. It means that the members waiting on the directory connector were denied, but the Connector Request Block, which would stop members from asking for the connector, was not recorded. Repeat the call to finish. The endpoint belongs to the beta Connectors API, which serves Claude Enterprise organizations only and excludes Claude Platform (Claude Console) organizations and organizations with HIPAA readiness enabled.